A downgrade from Claude Fable 5.1 delays the reporting of preserved-thinking edits on the Claude API. If the switch to an older model also introduces an edit, such as a re-rendered system prompt, a re-rendered tool list or stripped thinking blocks, the older model's turn does not surface it. The edit is reported only on the next turn served by Claude Fable 5.1. A clean response right after the downgrade therefore does not show that the history stayed intact.